**Q: Customers aren't supposed to see my instructions, so doesn't everything belong in the system prompt of my Claude support bot?**

Keeping instructions apart from the customer conversation is the usual reason for filling the system prompt, but Anthropic advises against it for a customer support agent. Claude works best when most of the prompt content is written inside the first `User` turn. The single exception is role prompting, meaning the text that tells Claude who it is.

For an insurance chatbot, the system prompt holds a short description such as "You are Eva, a friendly and knowledgeable AI assistant for Acme Insurance Company." The company background, the product list and the coverage details all go in the first `User` turn.